**Platform availability of prefix checks**

Prefix checks on thinking blocks are a stable feature for Claude models with preserved thinking. The check compares the `system`, `tools`, and earlier messages before each thinking block that a request sends back. Its status is stable on the Claude API, Amazon Bedrock, Amazon Bedrock (bedrock-runtime), Claude Platform on AWS, Claude Models on Google Cloud (Anthropic managed), Claude Models on Google Cloud (Google managed), and Microsoft Foundry.